**How to build a requirement citation with the ncr-writeup skill**

These steps follow the `ncr-writeup` skill of Anthropic's Claude for Manufacturing plugin, which writes nonconformance reports (NCRs). They produce the citation that says which requirement a part failed.

**Step 1. Find the document and its locator.** A locator is the exact place inside the document where the requirement appears, and it differs by document type.

| Requirement type | Where it lives | Locator needed |
|---|---|---|
| Customer drawing | M365 document library | Page, view or datum, and the feature |
| Internal specification | M365 controlled documents | Section number |
| Standard clause | The standards the plant is certified to, captured in `## Plant context` | Clause number, e.g. AS9100 8.5.1 |
| Customer purchase-order requirement | The ERP, or the PO document | The flowed-down line |

**Step 2. Record all four parts.** Write down the document, the locator, the characteristic and the stated value. Leaving out the locator makes the citation unusable, because "it's on the drawing somewhere" only sends the next reader back to search again.

**Step 3. Check the revision.** Cite the revision the part was actually built to, even when a later one is current.

**Step 4. Record any disagreement between revisions.** Put both revisions in the NCR and say which one the part was made against. Do not silently adopt the newer one. The skill holds that two revisions of a print in circulation is a genuine root cause, and among the most common in the industry. If the shop worked from Rev A while the library holds Rev C, that mismatch is probably the finding itself, so it goes into the NCR instead of being tidied away quietly.